**I renamed a plugin in my Claude Code marketplace. Where do I record the old name?**

Our `lint-helper` plugin is now `code-lint`, and we also killed off `old-formatter` entirely. Can the marketplace file express both changes?

**Answer:** Both go in the top-level `renames` object of `marketplace.json`. Each key is a plugin's former `name`. The value is the plugin's current name, or `null` when you removed the plugin and there is no current name to point to.

```json
"renames": {
  "lint-helper": "code-lint",
  "old-formatter": null
}
```

The direction runs from old to new: the former name is on the left. Use the JSON value `null` without quotes for the removed plugin, and place `renames` at the same level as `name`, `owner`, and `plugins`.